**A company that already routes all its AI traffic through one service**

At a software consultancy, every internal tool sends its model requests through one shared proxy. Daniel, who maintains it, is asked to bring the Office assistant online and wonders what cloud resources he has to create.

None. In the setup wizard of Anthropic's claude-for-msft-365-install plugin, the gateway path of the Claude Office add-in needs no provisioning. An LLM gateway is a service such as LiteLLM or Portkey, and the add-in talks to that gateway rather than to Google or AWS. The wizard asks for two values:

- `gateway_url`, the gateway's base URL
- `gateway_token`, the token

Where the token goes depends on how Daniel issues tokens. The manifest is the XML file deployed for the organization through M365 Admin Center. If the token varies per user, it goes in per-user config, handled in Step 5 of the wizard, instead of the manifest.